**Q: I just added a skill to our bootstrap endpoint. Do I have to tell everyone to restart Office before Claude sees it?**

No, a restart isn't the only way to pick it up. Claude for M365, deployed through Bedrock, Vertex AI, Foundry, or an LLM gateway, loads the `skills` array when the pane loads and at each scheduled bootstrap call before the response expires.

It also makes an extra call to the endpoint when a user does any of these:

- Selects New chat.
- Starts the first message of a chat, by typing it or selecting a suggested prompt.
- Opens a list of skills in any chat, by typing `/` at the start of a word in the chat input, or by selecting the + button at the bottom of the pane and then Skills.